**Letting the server read and write its own secrets**

Access to a secret manager for self-hosted Claude Managed Agents goes to a single identity, limited to the prefix under which the server writes vault credential secrets. The steps depend on the product. On Google Cloud, the comments of `gcp-secret-manager-role.yaml` contain commands to run. On AWS, fill in the placeholders of `aws-secrets-manager-policy.json` and attach the result to the server's identity. HashiCorp Vault follows the AWS pattern with `hashicorp-vault-policy.hcl`. All three files are in the archive's `iam/` directory.